**Q: I added a site to my allowed websites and also saved an API key for it, figuring both would help my Claude Science plugin. Claude still isn't using the key. What did I miss?**

The allowed websites entry is what gets in the way. If the site appears in your allowed websites in **Settings > Capabilities**, remove it there so that Claude can use the API key you saved. On Team and Enterprise plans, ask an Owner to remove it.

There's a trade-off to check before you do this: code outside your plugins may then lose access to that site. Also keep in mind that Claude uses a saved key for code running in the cloud, in your own chats that aren't shared.